**Time savings at Carta Healthcare from prompt-based feedback? Any number?**

Months down to a week, per registry, by the company's own account. Hannah Glaser, Carta Healthcare's Applied AI Applications Manager, said in an Anthropic article dated April 8, 2026: "What used to take months of engineering and QA per registry now ships in a week." She was describing the practice of placing clinical abstractors' feedback straight into the Claude prompts behind Lighthouse, the company's clinical data abstraction platform, instead of spending weeks converting it into data science models and custom code. A registry here is a collection of standardized data on patients who share a diagnosis, procedure, or condition.